Hana's Claude Code mod pauses risky commands for approval. She built the pause herself, with a promise that waits for a reply from her team's chat tool. When a reply took too long, the command she meant to hold was no longer held.

Hooks have a time limit, and time spent awaiting a promise of your own counts against it. Claude Code skips a hook that times out, so the held command would run. Time spent waiting inside `$.ui.ask`, the mods API method that puts a question to the user, doesn't count, so the wait belongs there:

```javascript
answer = await $.ui.ask('Run this command? ' + e.command, ['Run it', 'Refuse'])
```

To refuse the command if the `tool.call` hook does time out, she chains a `.catch` handler onto the registration that `on` returns. That handler is separate from the `catch` block inside the hook.